**Timeline: From U.S. Workplace AI Use to Anthropic's Enterprise Agent Guide**

**2023.** One in five U.S. employees, or 20 percent, reported using AI at work. This is the earlier figure against which the Anthropic Economic Index later compared its result.

**September 2025.** The Anthropic Economic Index found that the share of employees in the U.S. who reported using AI at work had reached 40 percent, twice the 2023 level.

**April 30, 2026.** Anthropic published the article "Building AI agents for the enterprise." In it, the company argued that the enterprises pulling ahead were "doing something different," and it described their conduct in three parts:

1. They are embedding agentic AI into how employees work, how processes run, and what products are possible.
2. They are encoding institutional knowledge into systems that compound over time.
3. They are seeing returns that competitors find difficult to replicate.

The same article presented a guide for leaders on the three pillars of enterprise AI transformation. To illustrate them, Anthropic drew on organizations that it said were already doing this work, namely L'Oreal, Lyft, and Rakuten. Customer stories from those three companies are part of the guide.